A swimming coach's nephew, Tomás, is building a server program that joins remote coaching calls and collects each athlete's picture frame by frame for later stroke analysis. He needs the actual pixels.

In the Zoom Video SDK for Linux, a C++ library, raw video is captured by subclassing `IZoomVideoSDKRawDataPipeDelegate` and subscribing an instance to a user's video pipe. The Zoom plugin's Linux guide in anthropics/knowledge-work-plugins calls its example subclass `VideoEncoder`:

```cpp
user->GetVideoPipe()->subscribe(ZoomVideoSDKResolution_720P, new VideoEncoder());
```

The first argument names the resolution, and the second is the delegate object that receives callbacks. Frames arrive in YUV I420 format through `onRawDataFrameReceived(YUVRawDataI420* data)`. A second callback, `onRawDataStatusChanged(RawDataStatus status)`, reports `RawData_On` or `RawData_Off`. If Tomás uses SDK 2.4.12, his subclass also needs `onShareCursorDataReceived`, which can have an empty body.